Claude proposes an edit to Hana's stylesheet that contains five separate changes. Four are what she asked for, but the fifth alters a color that the design team fixed last month. She wants to keep the four and drop the one.

The Claude Code VS Code extension offers two commands for reviewing a proposed edit one change at a time. Accept Change at Cursor accepts the change where the cursor sits, and Reject Change at Cursor reverts it. Hana puts her cursor on each wanted change and runs the first command, then moves to the color change and runs the second.

Neither command comes with a keyboard shortcut. The Command Palette (`Cmd+Shift+P` on Mac, `Ctrl+Shift+P` on Windows/Linux, then type "Claude Code") runs most of the extension's commands by name. Both commands require extension version 2.1.275 or later.